**TRES Finance LEDGER reports**

The LEDGER reports in the tres-report-create skill's TRES Finance catalog, each with the `exportFormat` value that identifies it, are Transaction Ledger (BASIC_RAW_TRANSACTIONS), Realized Gains & Losses (EXTENDED_RAW_TRANSACTIONS), Cost Breakdown Raw Transactions (COST_BREAKDOWN_RAW_TRANSACTIONS), Rollup Breakdown (ROLLUP_BREAKDOWN), Ledger Reconciliation (RECONCILIATION), Cost Basis Roll Forward (COST_BASIS_ROLL_FORWARD), Asset Roll Forward (ASSET_ROLL_FORWARD), ERP Pre-Sync (PRE_SYNC_JOURNAL), ERP Post-Sync (POST_SYNC_JOURNAL) and MT940 Statement (MT940). Rollup Breakdown needs extra parameters: without `identifier_In` holding the rollup parent hashes, it comes back empty.